One file stays in your current directory and the other gets stored away from your backups: that is how the key pair for encrypting a pre-upgrade database dump of self-hosted Claude Managed Agents is handled. The file kept at hand is the public key, `cma-backup.agepub`. The file stored separately is the private key, `cma-backup.agekey`, and you can't restore a backup without it. Operators who already hold a backup key use that one. Everyone else creates the pair with `age` 1.4.0 or later:

```bash
age-keygen -o cma-backup.agekey
age-keygen -y cma-backup.agekey > cma-backup.agepub
```